A treasurer for a youth football league wants to compare what each team planned to spend with what it really spent. She needs a workbook whose totals are calculated rather than typed in, with more than one tab, and she does not want to write the formulas herself.

Claude's file creation feature, announced by Anthropic on September 9, 2025, builds spreadsheets from a description, with working formulas and multiple sheets. One of Anthropic's own examples is a budget template with variance calculations, meaning the difference between planned and actual amounts, which matches her need closely. Anthropic's other two examples are financial models with scenario analysis and project trackers with automated dashboards. To get hers, the treasurer describes the workbook she wants in the chat, and Claude creates the spreadsheet with the formulas in place.